**Q: My understanding is that the part of planning where Claude Cowork saved HubSpot's Maggie Flinn the most time was the structure. Have I got that right?**

Yes. Flinn, Lead Program Manager at HubSpot, said "That structural thinking is what saves the most time." For an enablement roadmap she gave Claude Cowork parameters: quarterly goals, monthly milestones and a focus on user engagement across HubSpot's AI tools. She added context about team structure, adoption data and governance needs. Cowork returned a six-pillar roadmap with phased goals across the full year, specific deliverables on timelines, and a logical progression from foundation to scale to optimization. Organizing parallel workstreams into a coherent, sequenced plan would normally take her hours, she said.